Ines runs a small lab and leaves Claude Code working on her analysis machine overnight. She wants to message the session from outside the terminal, get answers back, and approve tool use remotely. A Claude Code channel fits: an MCP server that pushes events into a session. Channels are in research preview, and Team and Enterprise organizations must explicitly enable them.

Each of her three wishes maps to one capability in the `Server` constructor from `@modelcontextprotocol/sdk`. `claude/channel` makes Claude Code register the notification listener for her messages. `tools` lets Claude discover the reply tool. `claude/channel/permission` opts in to permission relay, which forwards approval prompts and is meant for channels with a trusted sender path.

```ts
const mcp = new Server(
  { name: 'webhook', version: '0.0.1' },
  {
    capabilities: {
      experimental: {
        'claude/channel': {},
        'claude/channel/permission': {},
      },
      tools: {},
    },
  },
)
```